# Why the Model Context Protocol adopted succession and amendment rules

SEP-2085 is a Process-type proposal for the Model Context Protocol (MCP) project, titled "Governance Succession and Amendment Procedures". David Soria Parra wrote it and also sponsored it. It was created on 2025-12-05 and submitted as PR #2085. Its subject is how the project is governed.

Two gaps prompted the proposal. The first concerned leadership. At the time, the MCP governance document named Justin Spahr-Summers and David Soria Parra as Lead Maintainers, also labelled BDFLs, and it was silent on what would follow if either or both of them left. An unexpected departure could have left it uncertain who led the project and who held decision-making authority.

The second gap concerned the rules themselves. No process existed for amending the governance document, so changes might have been made ad hoc, without proper community input or with unclear authority behind them.

SEP-2085 answered each gap with a new section of the MCP Governance document. The Succession section covers the transition when a Lead Maintainer leaves the role. The Amendment section covers how changes to the governance structure are proposed and approved. The timing was deliberate: the procedures were written while leadership was stable, to ensure continuity and give clear guidance for later situations.

The proposal has reached Final status. A Final SEP is kept as a historical record of the design as it was accepted, and it does not reflect changes made after finalization. For authoritative requirements, readers consult the current MCP specification and its changelog.